The probe, in the baseline step of Anthropic's single-agent-loop-kit skill, is a small run made before the full baseline. It takes two tasks, the cheapest one and the one expected to be heaviest, and runs them as their own variant named `probe`. The cheap task gets two reps (repeat runs) and the heavy task gets one. To find the heavy tasks, Claude reads the inventory's `context_read` column, which shows the agent that reads the most; that agent's tasks are the heavy ones.